ZDR feature lockdown and provisioning automation, two example IAM policies for Claude Platform on AWS, contrast in both effect and scope. The lockdown, for Zero Data Retention data, is a `Deny` on `CreateBatchInference` and `CreateFile` tied to one workspace ARN, and it needs an Allow policy beside it because it grants nothing. Provisioning automation is an `Allow` for five workspace-management actions on `Resource: "*"`. The wildcard is there because `CreateWorkspace` and `ListWorkspaces` are account-scoped.